`client.beta.vaults.*`, `client.beta.deployments.*` and `client.beta.deployment_runs.*` are Anthropic SDK call groups on which the SDK sets `managed-agents-2026-04-01` automatically. That is the general beta header of Claude Managed Agents, and it already enables Vaults, Credentials and Deployments. None of these three features has a beta header of its own, so SDK code that uses the namespaces above adds nothing.